**Claude Duet timeline: preview, release, and what was still to come**

**Research preview.** Anthropic first opened Claude Duet, its proactive agent for work, to startups, founders, and small businesses, then expanded to more users and countries.

**December 10, 2026: release without a waitlist.** Claude Duet left research preview and became available in more than 150 countries for Pro, Max, Ultra, and Team plans, though not in the EEA, the UK, or Switzerland. It ran on Claude Opus 5.5 by default. People could begin on the web at claude.ai/duet or install the iOS, Android, or Mac app, and the next step was to connect their work tools.

Anthropic described an agent that follows the connected chats and channels a user is in and surfaces time-sensitive matters, including those in which the user was never tagged. The stated range of work began with simple administration like calendar management and extended to prototyping web apps, building dashboards, and creating sales or financial forecasts.

**Thursday, December 17, 11 AM PT: scheduled webinar.** The announcement set this time for a live webinar with the team that built Claude Duet, open for registration to those who wanted to see the product in action.

**Undated work in progress.** As of December 10, Anthropic said it was working on letting people email and message Claude Duet on more of the platforms they use. It was also working to bring the product to the EEA, the UK, and Switzerland next. The announcement gave no delivery date for either item.